**Mapping out a wrapper trait for Claude file operations**

*I'm putting a thin trait over the Anthropic Rust SDK so I can mock file handling in tests. Before I design it, what is the complete set of file operations I'd have to cover? Also, should the wrapper inject any opt-in header?*

Your trait needs five methods to mirror the Files API client that `client.files()` returns: `upload`, `download`, `list`, `retrieve_metadata` and `delete`. The first sends a file to the Claude API, and `download` fetches a file that Claude created. The remaining three list files, look up a file's metadata and remove a file.

Leave the header logic out. In the Rust SDK the Files API is used with no beta header, so a call is as plain as this:

```rust
let file = client.files().upload(upload).await?;
```